**Evidence that freezing the system prompt worked**

A developer stores the rendered system prompt once, so that later Claude API requests stop invalidating `thinking` blocks on a preserved-thinking model such as Claude Mythos 5.2. Before the change, comparing the requests at the conversation's first break printed `system[0] changed at char 78`. The proof of success is that this exact line is no longer printed by `prefix_diff.py`. Once the line has gone to MATCH, the code change is kept. This comparison, used to judge each fix individually, is the pair diff.